**SSE response streams in SEP-2575**

An SSE (server-sent events) stream is one way a Model Context Protocol (MCP) server MAY deliver the response to any HTTP request under SEP-2575 (created 2025-06-18), in place of a single JSON object. It is marked by this header:

```http
Content-Type: text/event-stream
```

Only notifications, such as `notifications/progress` and `notifications/message`, travel as independent messages on the stream, and the final result follows them. SEP-2575 is a historical record of the accepted design; the current MCP specification is authoritative.